**Is `"enabled"` with a token budget still the right way to get Claude to think?**

*Our older integration sends `thinking.type` as `"enabled"` to Claude Opus 4.6, and I've always treated that as the standard setup.*

It still works on Claude Opus 4.6, but it is no longer the recommended choice. In the Claude Messages API, `"enabled"` selects extended thinking, in which Claude thinks against a token budget, and that mode is deprecated. A request of this type must include `budget_tokens`, and it may also carry `display` and the beta field `block_binding`.

Whenever a model takes both `"adaptive"` and `"enabled"`, pick `"adaptive"`, where Claude determines whether and how much to think. Claude Opus 4.6 takes both, so change the field to:

```json
{"thinking": {"type": "adaptive"}}
```

Remove `budget_tokens` at the same time, since it belongs to `"enabled"`.